A game studio runs build-status MCP servers behind a research preview MCP tunnel in Claude Enterprise, on a release before 3.0.0. During a leak response, the engineer reaches the point of checking the tunnel and spots a certificate nobody remembers. The instinct is to have an Owner revoke it straight away.

Hold off. When the tunnel's page says "Use connect tokens for this tunnel" or shows a **Beta token**, and you have to check a tunnel on a release before 3.0.0, ask your Anthropic account team for the check. Revoke no certificate until then.

A mistaken revoke is costly. When a certificate authority (CA) is revoked, requests fail immediately on any install that still uses it, until an Owner adds it again or you replace it. The hold covers certificates; the studio's Owner still rotates an exposed Beta token and revokes active Tunnels API keys where those cases apply.